Pictures reach a railway's lost-and-found system from three directions: staff snap new items on a handheld, passengers point to photos already online, and one reference chart of luggage types gets consulted all day. The Claude API has an image source type for each case, set inside an `image` content block.

- The handheld snapshot fits a base64 source, which embeds the encoded image in the request body.
- The passenger's photo fits a URL source, a reference to an image hosted online.
- The luggage chart fits the Files API: upload it once, then reference the returned `file_id` many times.

The deciding questions are where the image lives and how often it is needed. If the railway calls Claude through Amazon Bedrock or Claude Models on Google Cloud (Google managed), those questions fall away, since base64-encoded sources are the only kind available there.